**Q: What gets a proposed TRES Finance rollup rule thrown out or corrected before I ever see it as a proposal?**

The validation gate in the `tres-rollup-rules` skill, from the TRES Finance plugin for Claude Code, gives a DROP verdict to any candidate that matches 0 sub-transactions, since the rule would do nothing. It calls for a FIX on configuration problems:

- inverted dates
- min greater than max
- an identifier on the wrong direction
- mutually exclusive prefixes
- a bad `cutoffTime`

Candidates that are dropped, or whose fixes remain unresolved, do not proceed to Step 3, where the results are presented. Overlap with another rule is only noted and is not grounds for a drop by itself.